Whenever Leila needs feedback on a grant budget, she sends it to the two coworkers she writes to daily. They reply "looks good" within minutes, and neither knows grant budgets.

With her email connected to Claude, she can use the "phone a friend" prompt from Claude Academy's discernment toolkit, which has Claude search her email for reviewers with the right expertise. The prompt names four signs to look for: people she has gone back and forth with on the topic, people who get copied on it, people who have answered her questions about it, and people who own the decision it feeds into.

One line steers Claude away from her usual contacts: "Prefer people who know the subject and will push back over people I simply email a lot." Claude then suggests 2–4 people, and the prompt leaves contacting them to Leila.